`SessionCreateParams.builder()` and `client.beta().sessions().resources()` are the two entry points in the Anthropic Java SDK for putting an uploaded file into a Managed Agents session. The builder offers `.addResource(...)`, which applies while the session is being created. The beta resources service offers `add(session.id(), ...)`, which works on a session that is already open. Each route takes a `BetaManagedAgentsFileResourceParams` built with `.fileId(file.id())`, where `file` is the result of an earlier upload.

```java
var fileParams = BetaManagedAgentsFileResourceParams.builder()
    .fileId(file.id())
    .build();

// Route 1, at creation: SessionCreateParams.builder().addResource(fileParams)

// Route 2, on an open session
client.beta().sessions().resources().add(session.id(), ResourceAddParams.builder()
    .betaManagedAgentsFileResourceParams(fileParams)
    .build());
```